**`agent_needs_input` and `agent_completed`**

`agent_needs_input` is a Claude Code `Notification` hook type that fires when a background session starts waiting on your input while agent view is open in a terminal. It also fires when a terminal session shows you an agent team teammate's terminal setup question (v2.1.248 or later) or auto mode's notice about classifier request charges, and you haven't typed for about six seconds. `agent_completed` fires when a background session finishes or fails, and only while agent view is open in a terminal.